There is one opportunity to capture a customer's credentials when they link their Claude organization through Linked billing (beta): the code exchange response. Billing as your operator service account works without them, which makes them easy to drop. Keep them as secrets anyway, as you need them to use a separate credential for each customer. These credentials are the OAuth tokens, `access_token` and, if you asked for it, `refresh_token`. Replacing a lost refresh token requires unlinking the customer and a new link by them.